**My plan in QuickDesign is to generate at 720p with Seedance R2V and let Topaz bring it up to 1080p. That comes out just as clean as generating at 1080p, right?**

Usually it doesn't. The QuickDesign skill warns against treating `topaz-video-upscale`, its Topaz upscaling model, as a substitute for generating at 1080p in the first place. According to the skill, Seedance R2V (Seedance's reference-to-video mode) at 1080p produces a cleaner master than 720p output followed by a Topaz upscale "in most cases". If 1080p is your target, the skill's advice is to generate at that resolution directly.